When speed and a light file matter most in a TRES Finance transaction export, the report catalog in the tres-report-advisor skill points to one report as the lightest and fastest. That report honors whatever UI filters were set before exporting and delivers its data in just one Excel tab named raw_data. It is the Transaction Ledger, one of the Transaction Reports, whose API type is `BASIC_RAW_TRANSACTIONS`.